# Troubleshooting `web_fetch_20250910` in the Claude API

These entries concern the web fetch tool version `web_fetch_20250910` in the beta Messages endpoint (`POST /v1/messages`).

**A URL that should be reachable is not being fetched.** Check the domain lists first: `blocked_domains` names domains to block fetching from, and `allowed_domains` names domains to allow fetching from. Then look at `url_sources`, the object that determines which sources feed the set of fetchable URLs. Its keys `user_input`, `client_tool_results` and `server_tool_results` each govern one source, and one of them may be shutting out the place where the URL came from. A definition with no `url_sources` at all draws on every source.

**A server tool returned a link, `server_tool_results` is `{"type": "all"}`, and the link still does not count.** Among server tools, `web_search` and `web_fetch` are the only ones whose results ever contribute fetchable URLs. No setting of `server_tool_results` brings in the results of another server tool.

**A fetched PDF took more context than `max_content_tokens` suggested.** That field caps the tokens spent on web page text content, and binary content such as PDFs falls outside it.

**A text page went slightly past the number.** The `max_content_tokens` limit is approximate. Its smallest accepted value is 1.

**Fetched documents come without citations.** Citations are off by default for this tool. The optional `citations` parameter on the tool definition is where citations for fetched documents are configured.